**We got rate limited partway through an `axt-verify run`. Did I lose everything it had checked so far?**

No. When rate limiting, network errors, or server errors outlast the retries, the verifier for the Access Transparency transparency log (in beta) ends with exit status `3`, meaning the run could not complete. An unexpected response produces the same status. In `run`, whatever had already been verified is saved to the state file you passed with `--state`, so the remedy is to run the command again.

Don't retry forever, though. Once a run has succeeded for your organization, an exit status `3` that persists should be escalated.